**Can I send production traffic right after saving my EFS bucket selection?**

*It's a brand-new workspace, so everything goes to our bucket from the first request, correct?*

A new workspace isn't guaranteed that. With Enterprise Frontier Safeguards (EFS, in beta on Claude Platform), Sealed Safety Data (encrypted prompts, responses and model reasoning) might go to Anthropic-managed storage until the bucket selection takes effect. This can happen even if your organization has a Legacy Zero Data Retention (ZDR) arrangement. An existing **Legacy ZDR** workspace receiving its first bucket is an exception.

Start with test requests containing nothing sensitive. Watch for the first new object under `slab/` or `safeguards-data/slab/`, then wait 10 more minutes before sending real traffic. If another workspace already writes to that bucket, new objects don't confirm the change, so ask your Anthropic account team first.